Piping diagrams from a brewery get uploaded to a maintenance tool, which answers questions about valves and tanks. Its prompt is full of tricks added for an older model, and when small labels get misread, the developer's habit is to let the model think longer.

Claude Opus 5 is strong at understanding charts, documents and diagrams, and at visually replicating UIs and frontends. Prompt-side vision workarounds tuned for prior models might no longer be needed, so the developer re-validates each one against real diagrams before keeping it.

For the hard-to-read labels, tools are the better investment. Claude Opus 5's vision performance is strongest when it has tools to iteratively analyze an image, crop it and visually verify its work. Tool use is also a more cost-effective lever than thinking alone, so the developer adds a cropping tool first.